A developer testing Anthropic's Admin API from a terminal with curl writes the headers by hand, and there are two to remember. One holds the credential, for instance an `org:admin` OAuth token in `authorization: Bearer`. The other gives the API version and belongs on each request, not just the first. Its name is `anthropic-version`, and `2026-10-21` is an example value.

```bash
curl https://api.anthropic.com/v1/organizations/workspaces \
  -H "authorization: Bearer $ANTHROPIC_AUTH_TOKEN" \
  -H "anthropic-version: 2026-10-21"
```